Oskar is about to update a fleet of Macs at a publishing house and has heard that newer versions reject some Google key files. His file was generated by Google's tooling but points at the company's identity provider, and he wonders whether to delay the rollout.

The check belongs to Claude Desktop 18.57950.2 and later, on 3P with Google Cloud's Agent Platform (formerly Vertex AI). It refuses a credentials file whose `token_url` or `service_account_impersonation_url` is outside Google's own services, or whose `universe_domain` isn't `googleapis.com`. Files that Google's own tools write are accepted, and the address in `credential_source.url` can be the organization's identity provider's. If that field is where Oskar's provider appears, it is no reason for refusal.

On macOS and Linux, Claude also skips the check for a file that only root can change, in folders that only root can write.